`workflows.predefined_agents` is the list of already-created agents that a Claude Managed Agents (beta) workflow run may use. A workflow run is the server's background execution of a multi-agent program written by the agent. The list sits in the `multiagent_20261001` block in this shape, with the entries in place of the dots:

```text
workflows: {"type": "enabled", "predefined_agents": [...]}
```

It holds up to 20 entries, and they take the same forms as entries in the roster, `subagents.predefined_agents`.